150 characters is the most cited content that a single citation quotes in a Claude Messages API web search response. The quote adds nothing to input or output token usage, and neither do the source's title and URL that accompany it. A multi-turn application also has to return the citation's reference value, a string such as `"Eo8BCioIAhgBIiQyYjQ0OWJmZi1lNm.."`, in later requests. The quote is stored in `cited_text`, the source details in `title` and `url`, and the reference in `encrypted_index`.